**Why does our review block pointing a spare server at `_restored`?**

*A colleague rejected my change that starts a spare self-hosted Claude Managed Agents server on the `_restored` database after each backup test. No clients would connect to it. What's the harm?*

Your colleague is right to block it. The `_restored` database exists only to prove that the backup loads, and a server started on it acts on the backup's contents:

- It would run the backup's unfinished turns again.
- It would make calls to your inference provider and your MCP servers.
- If your deployment uses the Files API, it could delete your stored files.

None of this is needed to validate the backup, which passes once it loads without an error. Load it, check for errors, and drop the database.